To let Claude Code sessions in a self-hosted environment call an internal API without giving them its credential, something else has to attach the credential on the way out. That is the role of the self-hosted Agent Proxy, a public beta proxy run in your network: it asks Anthropic about the request first and, if the request is allowed, adds the credential saved for the host and forwards it. Choose short-lived tokens with a narrow scope, because everything a saved credential reaches is usable by sessions, and a service that echoes the credential in a response exposes it to the session.